**Building an impact report from session history on disk**

A Claude Code user's own session history already sits on their machine, in the files matching `~/.claude/projects/**/*.jsonl`. Collecting data for an impact report from those files needs no network calls: local file I/O and read-only `git` are enough. This is how the Receipts plugin for Claude Code gathers what it needs, with all of its reading done locally.